A manufacturer with several plants does not have to sit through the whole Claude for Manufacturing setup interview for each one. Time, vocabulary, capability and machining data are the groups scoped to a site, so Claude asks about them site by site and offers inheritance, following the rule in `reference/config-profile.md`. Whether there is a single plant or more than one is settled in Step 6 of the `onboarding` skill, the step that confirms sites.